With Anthropic's Design plugin newly installed, Tom, a product manager at a furniture retailer, has a mockup of a new cart page and is unsure how to ask Claude for a review. He wonders whether he must remember a special command.

There are several ways in to the plugin's design-critique skill, which comes from the anthropics/knowledge-work-plugins repository. The explicit way is the slash command followed by an argument, which can be a Figma URL, a screenshot or a description:

```
/design-critique $ARGUMENTS
```

Here `$ARGUMENTS` stands for whatever Tom supplies about the design. Ordinary wording also triggers the skill: "review this design", "critique this mockup" or "what do you think of this screen?". Sharing a Figma link or a screenshot for feedback is a trigger as well. Tom can therefore paste his screenshot with "critique this mockup" and skip the command.